**Decision guide: which model and effort level clears a 10/10 bar most cheaply?**

These comparisons come from the saved run of the Claude Cookbook notebook "Cost Optimization on the Claude API" (August 9, 2026). An insurance-claims agent had to decide all ten eval claims correctly to meet the quality bar. Every option below used prompt caching, which reuses tokens across turns, and ran for two trials. The results name models by family only. In Anthropic's Python SDK, the notebook sets effort by passing `output_config={"effort": "medium"}` to `client.messages.create`.

**Should the agent stay on Opus with effort turned down?** That passed, but it was not cheapest. Opus at low effort scored 10/10 for about $1,205 per 10,000 tasks. Sonnet at high effort reached the same score twice for $526 to $548, under half the price.

**Which Sonnet effort level won?** Medium. With auto caching on, it was the least expensive configuration in the model and effort sweep to pass all ten claims, at about $0.05 per task, or $494 to $500 per 10,000. The uncached Opus baseline cost $2,906 for the same volume.

**Is Sonnet at low effort worth trying to save more?** In this run it was not. It scored 9/10 at $484 and 8/10 at $519, so accuracy fell and one trial cost more than either medium-effort trial.

**What about Haiku?** It had the lowest price in the sweep, about $0.02 per task ($189 to $200 per 10,000), and it failed the bar with 7/10 and 4/10.

Because agent loops are nondeterministic, another run could rank these differently. For a production workload, run enough trials that adjacent configurations stop trading places between runs.